Several admins at a publishing house share responsibility for custom roles, and Lena, who coordinates them, keeps a spreadsheet where each is supposed to note any edit. Entries get forgotten, and she wants a weekly list of the roles that were touched.

The Claude Compliance API can replace that spreadsheet. Its activity feed, `GET /v1/compliance/activities`, logs an `rbac_role_updated` activity when an admin updates an RBAC (role-based access control) custom role. The `role_id` field on that activity holds the tagged ID of the role that was updated.

```
GET /v1/compliance/activities?activity_types[]=rbac_role_updated
```

Lena groups the results by `role_id` and reads `actor` and the optional `created_at` to see who edited each role and when. Permissions added or removed appear under their own types, `rbac_role_permission_added` and `rbac_role_permission_removed`.